# Why Claude Code sometimes won't share a session

Claude Code can share two kinds of session by link so that other people can read the conversation: cloud sessions, and Remote Control sessions, which continue a local session from another device. Sharing can be blocked at two levels before a link exists. The organization may have turned sharing off, or the server may refuse one particular session. A third kind of failure comes later, because a link that was shared successfully can also stop opening.

An organization-level block is visible in the interface. The **Share** button is dimmed and shows "Sharing is disabled by your organization." The remedy is to ask an Owner of the organization to turn on **Share cloud sessions**, which is in **Organization settings > Data and privacy** at claude.ai/admin-settings/data-privacy-controls. The setting is not a guarantee: under some compliance configurations, sessions still can't be shared when it is on.

A session-level block concerns content. Some sessions may hold material that recipients shouldn't see, so they can't be shared, and the attempt fails with a message such as "This session can't be shared." Repeating the attempt doesn't help.

Uploaded code is one example of a session-level block. On Enterprise and Team plans, a cloud session that uses uploaded code can't be shared, since there is no way to check who is allowed to see that code. A developer who wants colleagues to read work on that code starts a new session whose repository is on github.com and wasn't uploaded, and shares that session instead.